**I'm reusing my computer use executor for Claude's browser use tool. When one action in a multi-call turn fails, can I keep my existing "skipped" message?**

You need to change it. In the browser use tool (`browser_toolset_20260801`), a turn with several calls is a batch action, and its halt rule is: stop at the first failure, put your own error text in that call's result with `is_error: true`, and answer each later call with `is_error: true` and this exact text:

```json
{
  "type": "tool_result",
  "tool_use_id": "toolu_01Ez4kLb1nQ2vXo8sJ9pWm3c",
  "toolset_name": "browser",
  "is_error": true,
  "content": "Not executed: an earlier action in this turn failed."
}
```

The rest of the computer use tool's batch contract does carry over, with two exceptions: this halt text, and what the `content` of a successful result holds, which follows the browser member tools' own rules.